**Q: I nested my Claude tool class inside my service class in Java, without any modifier, and the tool input won't parse into it. What's wrong?**

The class needs to be `static`, or else top-level. When the Anthropic Java SDK turns a tool's JSON input into an instance of your tool class, it uses the Jackson Databind library (`com.fasterxml.jackson.databind`), and Jackson cannot instantiate non-static inner classes. The restriction comes from that library.

```java
class WeatherService {

    // Jackson cannot instantiate this:
    // class GetWeather { public String location; }

    static class GetWeather {
        public String location;
    }
}
```

Moving `GetWeather` out of `WeatherService` so that it is a top-level class also meets the requirement. Apply the rule to every class from which the SDK derives a tool for tool use.